# Worked example: who does what in LinkedIn Hiring Pro

Suppose a hiring manager who is an eligible LinkedIn member wants to advertise an opening with LinkedIn Hiring Pro, the Claude marketplace plugin for posting one free LinkedIn job. The plugin's listing divides the work among three parties: the member, Claude, and LinkedIn.

The member begins with the facts of the role. She shares or confirms its title, the company, and the location, followed by the workplace type and employment type, and then the responsibilities and skills. Claude's part comes next, which is to turn that information into a clear job description.

LinkedIn then takes its turn by opening an interactive review. There the manager sees the complete job and the Jobs Terms that apply to it. At this point the job has not been published. The final decision returns to her, because nothing is posted until she selects "Agree and post."

Later, the manager thinks of three follow-up requests:

- She would like a promoted job for the role. LinkedIn Hiring Pro does not create paid or promoted jobs.
- She notices a missing skill and wants to revise the posting, and she expects to close it once the role is filled. The plugin neither edits nor closes existing jobs.
- She wants help handling the people who apply. Managing applicants is not something the plugin does.

All three requests fall outside LinkedIn Hiring Pro. Because the plugin does not edit an existing job, the interactive review, which comes before "Agree and post," is where she would have been able to see the missing skill ahead of posting.